Anthropic's Founder's Playbook offers an exercise for testing a solution concept during the Idea stage. The founder presents the concept to Claude and asks it to identify the three assumptions the design depends on most heavily. Two follow-up questions come next: what would have to be true for each assumption to hold, and what the consequences are if any one of them doesn't. The exercise accompanies the guide's step on designing the final solution concept.